Get RBAC Group Default Claude Code Managed Settings can be called with curl to fetch an organization's default Claude Code managed settings. The Claude API endpoint is in beta and limited to Claude Enterprise organizations. In the command, `$ANTHROPIC_API_KEY` holds an organization-level Admin API key with the `read:claude_code_managed_settings` scope.

```bash
curl https://api.anthropic.com/v1/organizations/claude_code/managed_settings/rbac_group_default \
    -H 'anthropic-version: 2026-10-21' \
    -H 'anthropic-beta: ce-claude-code-managed-settings-2026-10-06' \
    -H "Authorization: Bearer $ANTHROPIC_API_KEY"
```